`stop_reason: "end_turn"` in a Claude API Messages response means Claude finished its response naturally. Its neighbor `stop_reason: "stop_sequence"` means something different: generation hit a custom stop sequence and ended there. Both values belong to the `stop_reason` field, which explains why the model stopped generating. TypeScript code can tell them apart with a plain comparison:

```typescript
if (response.stop_reason === "end_turn") {
  console.log("Finished naturally");
} else if (response.stop_reason === "stop_sequence") {
  console.log("Hit a custom stop sequence");
}
```